A craft brewery has an agent that drafts weekly ingredient orders on Claude Managed Agents (beta). The developer wants a cost line in the brewery's log at each stop and has written a separate lookup only for the case where the spending cap is hit, assuming that ordinary stops report nothing.

One handler covers every case. Immediately before a session goes idle, whatever the stop reason, it emits a `session.usage` event: a snapshot of cumulative usage and list cost (consumption priced at public list rates). The event appears on the session stream and in the events list, so it can be read live or afterward.

Hitting the budget follows the same rule. The `session.status_idle` event whose `stop_reason` is `budget_reached` always comes directly after a `session.usage` event. The developer keeps the latest usage snapshot and writes it out when the idle event arrives.